The Server-side fallback responses reference specifies the output side of server-side fallback on the Claude API, where another model has taken over a refused request. It states what a response holds after a fallback when the request is streamed, and what it holds when the request is not streamed. It also sets out what the developer sends back on the next turn, which matters for any conversation that continues after the fallback.